AI Fluency for Scientists, a Claude Academy course in beta, has learners build three things. The first is a workspace where Claude already knows their research, so they stop explaining it. The second is an agent that finds the new papers in their field and reports to them every week. The third is a five-task benchmark that shows whether a new model is better at their work.